**Which skills ship with Recruiter BFF?**

The Recruiter BFF job search plugin, listed in the Claude marketplace, includes eight skills. Their names are application-tracker, contacts, evaluate-role, find-jobs, interview-guide-engine, job-search-automation, job-search-setup and your-materials. Each handles a separate piece of a job search. For instance, the listing says job-search-setup builds the searches that the other skills reuse, evaluate-role scores a single posting, find-jobs scans for matching roles on demand, and your-materials improves the user's resume, LinkedIn text and written application answers.